Every small web project a freelance designer starts with Claude begins with the same starter files, whether the client wants a task list or a fitness tracker. She wants to save that starting point somewhere Claude can reuse it.

The skill-creator skill in Anthropic's financial-services repository answers with an example of when to bundle an asset, meaning a file used in the output Claude produces and not loaded into context. Its example is a `frontend-webapp-builder` skill for queries like "Build me a todo app" or "Build me a dashboard to track my steps." The analysis finds that writing a frontend webapp requires the same boilerplate HTML/React each time. The guide therefore suggests storing a template containing those boilerplate HTML/React project files in the skill:

```
assets/hello-world/
```

For the designer, the repeated starter project belongs in her skill's `assets/` folder.